**Decision guide: what you commit to with Enterprise Frontier Safeguards on Claude Platform on AWS**

Enterprise Frontier Safeguards (EFS) is in beta, and several of its setup choices are hard or impossible to reverse. Settle these questions before saving a workspace's Data retention settings in the Claude Console.

**Do you need your own key?** It isn't required. EFS demands your own bucket, but a workspace without a customer-managed key is encrypted with an Anthropic-managed one. If you do want a key, create the workspace first, because the sample key policy includes its compartment ID. Then make the key in AWS KMS in that workspace's region and register it under **Encryption keys**.

**Is this the right bucket for this organization?** Once a workspace uses a bucket, that bucket is tied to the organization and its storage destination can't be deleted. Plan as though the tie is permanent. A bucket saved under **Safety Case and Transcript storage** can't be cleared while the workspace remains on EFS, and switching to another bucket starts with a request to your Anthropic account team.

**Who will review Safety Cases?** Your own people. Anthropic Human Review, performed by a small, specialized team at Anthropic, is always off under EFS. The save turns it off, and once that takes effect, Anthropic's team stops reviewing the workspace's new prompts and responses.

**Are you ready for Access Transparency?** This feature records Anthropic personnel access to the data it covers. EFS turns it on for the workspace, and you can't turn it off. It depends on the Compliance API, so with that API off, Anthropic rejects the save.